An organization with contracted rates may want Claude Code's reported spend to reflect those rates rather than list price. The setting that makes this change is `modelPricing`. Developers cannot supply it through their user, project, or local settings files, because the key is limited to managed settings, the configuration that the organization itself deploys.